**Q: We finished enabling HIPAA on Claude Enterprise last week. Our developers want to know whether Claude Code and Cowork came along with it.**

They didn't, at least not from that step alone. Turning on HIPAA for a Claude Enterprise organization does not by itself bring Claude Code or Cowork under your Business Associate Agreement (BAA). There is a second action: the organization's Primary Owner must apply the HIPAA configuration to Claude Code (local mode), which is Claude Code in the terminal and in Claude Desktop's Code tab, and to Cowork (local mode), which is Cowork in Claude Desktop. At present, only organizations with an Anthropic account team can get that configuration. The Help Center article "Unified Claude Coverage for HIPAA customers" explains how to obtain it and how to prepare.